Lead data and enrichment is the one optional third connector category that the `smb-onboard` checklist in Anthropic's Small Business plugin allows for the customer follow-up headache. It fills in company size and industry when the CRM's leads carry no company record. Because it is metered (credits per row), it is never the first ask and is never named by vendor in the checklist. If the owner already has one, it is connected after the CRM and `lead-triage` uses it; if not, the recipe runs without it.